**`~/.claude.json`: restoring a backup when the file is damaged**

`~/.claude.json` has a dialog in Claude Code that appears when the file is damaged. Claude Code 2.1.361, released on January 6, 2027, added a new option to that dialog: restoring a backup. The restore choice is offered in the same place where the damage is reported.